**Does the litigation-legal demand triage give a bottom-line rating, or just a lot of hedged analysis?**

It gives a rating. The `/demand-received` skill in Anthropic's claude-for-legal litigation-legal plugin ends its merit assessment of an inbound demand letter with one of four triage levels: substantial merit, debatable, weak, or frivolous. The skill's instruction to Claude on tone is short: "Be blunt. The user is triaging, not writing the brief." The rating follows a structured read of the facts, legal basis, each side's strength, damages and leverage, and the skill says that this read is not a legal opinion.